**Whether an unrelated event or a worsened condition counts as an AE**

A medical problem does not need to be caused by the study treatment to be recorded as an adverse event (AE). Any untoward medical occurrence in someone given a pharmaceutical product or medical device qualifies, related or not, including unfavorable signs, symptoms or disease that are temporally associated with using the intervention. A condition the participant already had also qualifies if it gets worse. That is the ICH-GCP definition, with the pre-existing condition rule, that Anthropic's clinical-trial-protocol skill (anthropics/healthcare repository) has Claude place in subsection 8.3.1 of a protocol.